**Paying again for context after each render**

An animation pipeline tool lets a Claude Opus 5.6 agent launch a render check that takes about twelve minutes. The developer notices that the request after each check gets no benefit from the cached prompt.

The timing explains it. Claude Platform's prompt cache lasts 5 minutes by default, and it can expire while a long command or test is still running. Claude Opus 5.6 can be more likely to run such commands. When commands outlast 5 minutes, switch to the 1-hour cache duration. In Anthropic's testing, that reduced the cost of tasks with long commands by about 20–25 percent.

The longer duration has a price: writes to the 1-hour cache cost more. Choose per workload. The render agent is a good candidate, while the same tool's quick file-renaming agent doesn't run commands long enough to call for it.